**Q: Marketing asked me to make sure our Claude chat assistant "stays on brand." What does that mean in engineering terms?**

It translates into two guardrails for a Claude customer support chatbot.

One is a competitor mention filter. Implement it to maintain brand focus and keep the assistant from mentioning any competitor's products or services.

The other is output consistency. Take measures that prevent Claude from changing style or going out of character, and make sure they hold even during long, complex interactions. If your assistant is a persona such as Eva, the Acme Insurance Company assistant in Anthropic's example chatbot, it should keep the same style and character late in a lengthy conversation as it had in the greeting.